A newer agent in Claude Code, such as a re-spawned background agent, may take over a name that an older subagent was using. Claude may still need to talk to the older one while it's running. The name now points to the newer agent, so Claude addresses the older subagent through `SendMessage` by the agent ID it was given at spawn time.